An IT manager at a software startup is scripting the setup of a new support team. She has to see which sets of privileges already exist, add one, change it later and remove any that go unused.

The Roles tag of the Zoom Contact Center API handles this, with 10 operations in total. The Contact Center reference in the Zoom plugin for Claude (anthropics/knowledge-work-plugins) gives five for basic role management:

```
GET    /contact_center/roles            listRoles
POST   /contact_center/roles            createRole
GET    /contact_center/roles/{roleId}   getRole
PATCH  /contact_center/roles/{roleId}   updateRole
DELETE /contact_center/roles/{roleId}   deleteRole
```

Listing and creating use the collection path `/contact_center/roles`. Reading, updating and deleting target one role through `{roleId}`, and updates use PATCH. The other five operations cover duplicating a role, deleting privileges and managing a role's users. All paths follow the base URL `https://api.zoom.us/v2`.